# How the self-hosted Docker sandbox demo runs a session

Anthropic's claude-quickstarts repository contains a demo, at `managed-agents/self-hosted-sandboxes/docker`, that runs managed-agent sessions on hardware the user controls. It relies on a self-hosted environment, which acts as a work queue rather than a sandbox template, and it divides the job between two `ant` CLI commands.

The first command runs on the host. `ant beta:worker poll` watches the self-hosted environment and claims sessions from it. For each claimed session, the poller's `--on-work` script starts a short-lived Docker container. Since the poller long-polls the API for work, nothing in this arrangement is exposed to the internet.

The second command, `ant beta:worker run`, is the container's entrypoint. It downloads the agent's skills, serves the session's tools (`bash`, `read`, `write`, `edit`, `glob` and `grep`), and sends heartbeats on the work-item lease. Sixty seconds after the session goes idle, the container exits.

Both halves authenticate with the same credential, the environment key. The poller uses it to claim work, and the script `on-work.sh` hands it to every container, where `ant beta:worker run` needs it for three things: the session's event stream, the lease heartbeat and the skills download. This has a consequence for isolation. An agent runs arbitrary bash and can therefore read its container's environment, so the containers limit the blast radius for the host but do not separate sessions from one another. The repository's `docker-memory/` variant shows a per-session token split that does isolate sessions.